Inscribe integrated Claude with the Amazon Web Services (AWS) infrastructure it already had. According to CTO Conor Burke, quoted in Anthropic's case study, the work began quickly: "We started testing and deploying Claude in Amazon Bedrock within a day." He said this allowed Inscribe to iterate on and refine its AI Risk Agents, the tools that automate fraud detection, document verification, and risk analysis for banks and fintechs, at a fast pace.